**Why SEP-2133 was written**

SEP-2133 ("Extensions", created 2025-01-21) addressed a gap in the Model Context Protocol (MCP): at that time, MCP offered no guidance on how extensions, meaning optional additions to the specification, should be proposed or adopted. Lacking a process, it was unclear how extensions were governed, what was expected of implementations, and how the specification should reference them. The proposal has since reached Final status and serves as a historical record, while the current MCP specification is authoritative.